"Reasoning field comes back blank," reads the bug report from a tester on a kayak-rental pricing tool. The tool calls `claude-opus-5-6` through the Messages API in Python with `thinking={"type": "adaptive"}`, and the tester attached a response shaped like this:

```json
{
  "content": [
    {
      "type": "thinking",
      "thinking": "",
      "signature": "EosnCkYICxIMMb3LzNrMu..."
    },
    {
      "type": "text",
      "text": "The weekend pass is cheaper for your group. ..."
    }
  ]
}
```

The report can be closed, since this is expected output. Thinking is the reasoning Claude does before it answers, and its text is hidden by default. The first block therefore carries an empty `thinking` string alongside a `signature`, and the `"type": "text"` block after it holds the answer.

If the team wants something readable there, `thinking={"type": "adaptive", "display": "summarized"}` fills each thinking block with a summary at the same cost.